**I only got 20 plugins back and we have far more. Can I ask for all 500 at once?**

Twenty is the default page size of the Claude API's List Plugins endpoint (`GET /v1/organizations/plugins`). The `limit` query parameter controls how many items come back per page, and it accepts values from `1` to `100`, so 500 in a single page is out of range.

```bash
curl "https://api.anthropic.com/v1/organizations/plugins?limit=100" \
    -H 'anthropic-version: 2026-10-21' \
    -H "Authorization: Bearer $ANTHROPIC_API_KEY"
```

To reach the rest, send the response's `next_page` token as the `page` parameter and repeat until `next_page` is null. The Plugins API is available only to Claude Enterprise organizations, and not to those with HIPAA readiness enabled.